Every morning Luis loses time deciding which subject to practice, and every evening he forgets to log how it went. Two commands in the law-student plugin of Anthropic's claude-for-legal repository connect to the study plan and cover both ends of his problem.

```
/law-student:bar-prep-questions
/law-student:session <subject> <n>
```

`/law-student:bar-prep-questions` reads the study plan to know which subject is scheduled for today. The plan exists partly for this purpose: it gives other skills a shared schedule, so the student isn't asked what to study each time a session opens. `/law-student:session <subject> <n>` works in the other direction and writes its results to the plan's `session_history`, the list of completed sessions in `study-plan.yaml`. The study-plan skill re-reads that history when Luis runs `/law-student:study-plan --update`.